**Still polling for memory store changes in Claude Managed Agents. Is there a better way?**

*We run a cron job that checks our Managed Agents environments and memory stores for lifecycle changes, because I understood webhooks didn't cover those resources.*

That understanding is out of date. As of July 22, 2026, webhooks for Claude Managed Agents report on the lifecycle of both resources. Environments have four event types under `environment.*`, and memory stores have three under `memory_store.*`. With those webhook events, your application can respond when an environment or a memory store goes through a lifecycle change, and it does not need to poll to find out.